**Is the Claude Files API still beta? I'm on Go and wondering which header to send.**

The Claude Files API is out of beta, so there is no header to send. In the Anthropic Go SDK, file operations live on `client.Files`, and you call them with no beta header at all. The one condition is your SDK version: this usage needs Go SDK 1.65.0 or later. If your project pins an earlier release, upgrade it first. After that, an upload is an ordinary call:

```go
f, _ := os.Open("./upload_me.txt")
defer f.Close()

meta, err := client.Files.Upload(ctx, anthropic.FileUploadParams{
    File: anthropic.File(f, "upload_me.txt", "text/plain"),
})
```